**Can Claude help me build an app that runs inside GitBook, say one that adds my own block type to the editor?**

That is the job of the `build-integration` skill in the GitBook plugin from the Claude Marketplace. GitBook calls such apps integrations. An integration runs inside GitBook and can add custom blocks, react to events, connect external services via OAuth, and extend the editor. A custom block is therefore one of the things these apps are meant for. The skill covers building an integration, developing it and publishing it.